**Output styles in Claude Code and the Claude Agent SDK**

An output style is a saved set of instructions that changes Claude's role, tone, and output format in Claude Code and the Claude Agent SDK. Each style is stored as a markdown file. The file opens with frontmatter for metadata, with fields such as `name` and `description`, and the prompt content follows. A style can be reused across sessions and projects.

```markdown
---
name: Code Reviewer
description: Thorough code review assistant
---

You are an expert code reviewer.
```